An administrator named Kwame renamed a running agent session, and his sync script promptly blanked the spending limit and labels in the company's local copy. The script assumed each change notice described the whole session.

In Managed Agents on the Claude API, the notice is the `session.updated` event, emitted when an UpdateSession request changed at least one field. It carries only the fields that changed, drawn from `agent`, `budget`, `metadata` and `title`. A rename therefore brings `title` and none of the other three. Kwame's script should overwrite only the fields that are present. One gap remains: `metadata` is also absent when it was cleared to empty.

Timing matters too, because the new configuration applies from the next turn. He can review the history with the beta List Events endpoint:

```
GET /v1/sessions/{session_id}/events?types[]=session.updated
```